**We have no finops team. Does Anthropic's Claude Enterprise cost webinar offer anything for us, and does it cover new features?**

Yes on both counts. Anthropic's on-demand webinar "Scaling Claude with Cost Controls" teaches three commitments for keeping Claude Enterprise consumption pricing predictable with one admin and no finops function, meaning no dedicated financial operations group. Anthropic lists this topic under the heading "Spend without surprises." A separate topic, "Catch the newest features," covers what had just shipped for cost management at the time of the webinar and what was coming next, which Anthropic says comes straight from the product team. The session lasts 45 minutes and features Mark Dominguez of Customer Success at Anthropic.